**Finding out which skill produced a page**

A reader holding a report from the Claude for Manufacturing plugin can learn which skill generated it by looking at the bottom of the page. One unobtrusive line in the small `--text-xs` size reads "Generated by", then the skill's name in a `<strong>` element, then "— Manufacturing". That line is the artifact's footer, which uses the `page-footer` class in the plugin's shared house style:

```html
<footer class="page-footer">Generated by <strong>data-consolidate</strong> — Manufacturing</footer>
```